**The depth limit of 1 for coordinator agents**

A depth limit of 1 governs coordination among Claude Managed Agents defined with the Anthropic Terraform provider: an agent that a coordinator references cannot carry its own `multiagent` orchestration configuration. Missing agents and archived agents cannot be referenced either. Destroying or replacing an `anthropic_beta_agent` through Terraform archives it. These three requirements belong to the `multiagent.coordinator.agents` list, which names the agents that a coordinator may spawn as session threads.

```terraform
resource "anthropic_beta_agent" "worker" {
  model = { id = "claude-opus-5-5" }
  name  = "Worker"
}
```